Claude Opus 4.6 is an older model in Anthropic's Opus line on the Claude API. It has a 1M-token context window and supports adaptive thinking, which is the recommended thinking mode for it. Maximum output is 128K tokens, with one condition: requests for large outputs from Claude Opus 4.6 must use streaming.